# Questions about permissions and limits in the Verification Portal

These answers cover linking AWS accounts, Google Cloud projects and Azure subscriptions on Claude Platform.

**The portal says “Admin access needed”. What should I look at first?**

Start with the organization that you’re signed in to. If it isn’t the one that you want to link from, open the portal in the correct one. If it is, and your role can link accounts, click **Try again**. Without such a role, ask a person who holds it to do the linking.

**Why is there no Link account button on my page?**

The message “You have view-only access here” comes with a page that has no **Link account** button. Ask an admin of all the organizations that are linked to yours in the portal, or contact Anthropic support.

**Can I switch to a different organization where the button appears?**

Don’t do that. You can’t move the link afterward.

**I keep getting “This account is already linked somewhere else”. Will another attempt work?**

No. A cloud account can have a link in just one place at a time. See whether one of your other organizations holds it, and ask your account team or Anthropic support to move the account.

**What does “Account limit reached” count?**

It counts the accounts that your organization has linked on the cloud that you selected, and it appears once you’re at the maximum. Your account team or Anthropic support handles requests to link more. If the message shows up at **Next** while you’re granting access again to an account that is already linked, contact Anthropic support and state that it’s already linked.